**Design note: a long-running document assistant on Claude Models on Google Cloud (Anthropic managed)**

This note records which platform features a support assistant would rely on. The assistant answers questions about PDF manuals over many turns, and it calls the Messages API through Claude Models on Google Cloud (Anthropic managed).

**Inputs and responses.** PDF support, vision (images), the Files API, citations and search results are all available, as is multilingual support for users who write in other languages. Replies can use message streaming, and fine-grained tool streaming is offered. Token counting, batch processing, fast mode, data residency and the Models API are also present if the design grows.

**Caching.** The same manuals recur across turns, so prompt caching is part of the plan. It has two durations: 5 minutes, which is the default, and 1 hour. Automatic caching, explicit cache breakpoints and cache diagnostics are all supported.

**Reasoning.** Adaptive, extended, interleaved and preserved thinking are supported, along with turning thinking off and setting effort. Four related features are beta: thinking progress updates, thinking titles, per-message effort and task budgets.

**Conversation length.** Mid-conversation system messages are the one item in this group without a beta label. The beta items are context editing, on-demand compaction with its tool runner compaction helper, threshold compaction, message threads, Resumable Messages, mid-conversation tool changes and turn-scoped system messages.

**Decision.** The first release uses only features with no beta label: PDF support, citations, streaming, prompt caching, effort and mid-conversation system messages. Compaction and context editing are deferred to a later trial. Before picking a model, the team checks the **Availability** section of each feature's page to see which models support it.